Gabriel administers a shared Python repository where unformatted code fails the build. He added "always run the formatter after editing" to the instructions that set how Claude Code responds, and he wants to know whether that line is a guarantee.

It is not. Those instructions are an output style, which Claude follows but which nothing enforces. A style doesn't guarantee that something always happens or never happens.

For something that must occur every time without exception, Claude Code offers hooks. Claude Code runs a hook itself at a lifecycle event, so the result doesn't depend on Claude following an instruction. Formatting after each edit is a typical case, and blocking a command is another.

Gabriel sets up the formatting step as a hook and removes the line from the style, which goes back to covering only voice, length, and format.